**Reading nulls, dates and IDs in a Bedrock agent response**

A null `archived_at` in a response from Claude Managed Agents on Amazon Bedrock (beta) means the agent has not been archived. A null `system` or `description` shows that the system prompt or the description has no value yet. The timestamp that stays fixed across versions, the creation time of version 1, is `created_at`. These fields, along with an `id` prefixed `agent_`, belong to the object of `type: "agent"` that the Create Agent call sends back.